Every request to a brewery's inventory-agent endpoint gets a 200, whether it was forged, irrelevant, interrupted by a restart or fully processed. The access logs tell the developer nothing.

Anthropic's sample Python webhook handler for Claude Managed Agents (beta) self-hosted workers separates those outcomes into four responses:

| Case | Status | Body |
| --- | --- | --- |
| Signature fails verification | 401 | `{"error": "signature verification failed"}` |
| `event.data.type` is not `session.status_run_started` | 200 | `{"status": "ignored"}` |
| Canceled while awaiting the work | 503 | `{"status": "shutting down"}` |
| Queued work finished | 200 | `{"status": "ok"}` |

Two cases share status 200, and only the body distinguishes a skipped event from completed work. The sample sends `ok` after the queued work is done, so the request stays open while the items run.